Dmitri manages a mixed fleet of engineering laptops, some missing packages. He wants certainty that Claude never runs shell commands without isolation, even on a half-configured machine. Two keys in Claude Code managed settings make the sandbox, the isolated environment for Claude's shell commands, a precondition:

```json
{
  "sandbox": {
    "enabled": true,
    "failIfUnavailable": true,
    "allowUnsandboxedCommands": false
  }
}
```

On an engineer's machine, Claude Code then refuses to start if the platform is unsupported or a sandbox dependency is missing. Should the sandbox break later, each sandboxed command is refused. A command that fails inside the sandbox can't be retried outside it. Dmitri should know what remains open: an engineer can still run a command outside the sandbox from the `!` prompt, and `sandbox.excludedCommands` in an engineer's own settings has no managed-only lock.